How Claude Tag moves permissions from per-user to per-channel, and how admins can scope Claude's own accounts in a workspace, is covered in an article on claude.com titled "Agent identity in Claude Tag: a new access model for autonomous, team-wide AI." The byline credits a member of technical staff on the Claude Code team, Noah Zweben, as its author.